A front-end engineer building a recruiting app with Vite has been told that sharper video in her embedded Zoom interviews depends on a server setting. She wants the exact lines and the file they belong in.

The Zoom Meeting SDK for Web relies on SharedArrayBuffer for 720p/1080p video, gallery view, virtual backgrounds and background noise suppression. The zoom-meeting-sdk-web skill in Anthropic's knowledge-work-plugins repository says to enable it with two HTTP headers, `Cross-Origin-Opener-Policy: same-origin` and `Cross-Origin-Embedder-Policy: require-corp`, known as COOP and COEP. In a Vite project they go under `server.headers` in `vite.config.ts`. The skill also warns that these headers can break navigation.

```typescript
// vite.config.ts
export default defineConfig({
  server: {
    headers: {
      'Cross-Origin-Embedder-Policy': 'require-corp',
      'Cross-Origin-Opener-Policy': 'same-origin',
    }
  }
});
```